Citi said it chose to use Claude as part of its AI-powered Developer Platform. In a statement quoted on Anthropic's Claude for financial services page, Citi gave its reasons as Claude's advanced planning and agentic coding capabilities, its focus on safety and reliability, and its compatibility with Citi's workloads.